`error.details.error_code` is the location in the response body where the Claude API's Create Workspace Member endpoint puts its endpoint-specific error codes. Two codes can appear there for this endpoint: `workspace_member_limit_exceeded` (HTTP status 400) and `sandbox_egress_restricted` (HTTP status 403). They are not the only possible failures, because any method, including this one, can also return the API's general HTTP errors.